A contractor working on a real estate agency's app has reached the last step of Zoom login. The user approved access and Zoom redirected back with a code. She sent a hashed value at the start, saved the original, and asks how to turn the code into a usable credential.

Her flow uses PKCE (Proof Key for Code Exchange), in which the saved original is the verifier and the hash is the challenge. Per the zoom-oauth skill in the partner-built Zoom plugin (anthropics/knowledge-work-plugins), the exchange is the authorization code request with a `code_verifier` parameter added:

```bash
POST https://zoom.us/oauth/token?grant_type=authorization_code&code={CODE}&redirect_uri={REDIRECT_URI}&code_verifier={VERIFIER}

Headers:
Authorization: Basic {Base64(ClientID:ClientSecret)}
```

The four query parameters are `grant_type`, `code`, `redirect_uri` and `code_verifier`. Zoom verifies that SHA256(verifier) equals the challenge and then returns the access token.